Five percent of Claude Sonnet 5.6's $2 base input price gives $0.10 per million tokens read from the cache. Reusing that percentage on another model is valid only for Claude Sonnet 5.5, Opus 5.5 and Opus 5.6. Claude Fable 5.2, Fable 5.1, Mythos 5.2 and Mythos 5.1 charge 2.5% of base input, and other models charge 10%. The cache read rate in prompt caching must be looked up model by model.